Who decides which sites Claude may fetch from? An organization admin can, by setting allowed or blocked domains in the Claude Console's Capabilities page when web fetch is turned on. A developer can too, inside the web fetch tool entry of a Messages API request, choosing either an allowlist or a blocklist but never both. The allowlist field is `allowed_domains`; the blocklist field, shown here, is `blocked_domains`.

```json
{
  "type": "web_fetch_20250910",
  "name": "web_fetch",
  "blocked_domains": ["private.example.com"]
}
```